**I thought Claude Mythos Preview was open to everyone with a Google Cloud project. Is there a setting I'm missing?**

It isn't open to everyone. Claude Mythos Preview is a research preview, and Claude Models on Google Cloud (Google managed) offers it to invited customers. Having a project that can use Agent Platform is a general prerequisite for calling Claude there, but access to this model depends on an invitation. Project Glasswing (https://anthropic.com/glasswing) has more information.

Keep it separate from the numbered Mythos models on the same service. Claude Mythos 5.2 (`claude-mythos-5-2`), Claude Mythos 5.1 (`claude-mythos-5-1`) and Claude Mythos 5 (`claude-mythos-5`) are listed as their own entries, and each of those has limited availability.